**The `storage` type of block**

`storage` is one type of block for dangerous cloud calls in Claude Code's self-hosted Agent Proxy. Turning it on makes the proxy refuse S3 copies and S3 batch deletes. It covers a gap in a Claude Tag bundle's path limits, which don't check the object that a copy reads or the objects that a batch delete removes. Blocks are set through the `SELF_HOSTED_AGENT_PROXY_BLOCK_DANGEROUS_CLOUD_CALLS` environment variable, which takes `all` or a list of types. They are off by default and best effort, so rely on the AWS identity's permissions as the limit.